**Worked example: moving an agent's tools in-house**

A team has built a build-diagnosis agent with Claude Managed Agents (beta) on the Claude API. They began in a cloud environment, where Anthropic runs the sandbox (the isolated workspace for commands and files), as recommended for newcomers. Now the agent's bash commands must query an internal build service that isn't publicly routable, so the tools have to run on infrastructure that the team controls. That need justifies a self-hosted sandbox.

**What stays the same.** The agent definition needs no edits. Model, prompt and tools are configured on the agent rather than on the environment. The team creates a `self_hosted` environment and references its ID in new sessions.

**What changes behind the same path.** The agent uses a memory store, which it finds at `/mnt/memory/` both before and after the move. In the cloud environment Anthropic mounted it there. In the self-hosted sandbox it is downloaded to that directory and kept in sync by the worker, the program that the team runs to execute tool calls.

**What joins the team's duty list.**

- Running the worker hosts, hardening them and setting their network limits.
- Looking after the environment key with which the worker authenticates.
- Mounting input files and the GitHub repository, which Anthropic handled previously.
- Managing the sandbox lifecycle, also formerly Anthropic's work.

Network reach now follows the team's own network policy instead of rules set on the environment. The agent also uses a private MCP server for tickets. Anthropic makes that connection, not the worker, so the team requests access to MCP tunnels, a research preview usable with either environment type.